# Design note: limits and accounting for resumed turns

**Context.** Our report generator uses the Anthropic Python SDK with `BetaAutoResumeMiddleware`, which issues follow-up requests so that a turn that stops early is returned whole. This note records how we bound that work and how we read the result.

**Default limit.** The shared client sets `max_resumes=3`, meaning no turn is resumed more than three times. The middleware also accepts `should_resume`, a function that makes the decision on each occasion and can be async with an async client. Either argument works alone, and both can be given. Message threads (beta, with server-side history) follow the same limits.

**Overrides.** A call that needs other limits adds its own `BetaAutoResumeMiddleware` using `client.with_middleware()`, and the most recently added instance wins. A call that should never be resumed passes `resumption={"type": "disabled"}`.

**Unfinished turns.** A turn that reaches the limit is handed back as it stands, so callers must expect partial results. A truncated block in a turn that was not resumed is found in `incomplete_content` and is absent from `content`. Callers of `parse()` or `stream()` get `parsed_output` equal to `None` while the answer is still cut off, unless a complete text block preceded the cut.

**Token accounting.** `usage` reports the total for the turn. When several models served one turn, though, `usage` reflects only the last of them. In that case we read `usage.iterations`, which covers every model.